**Added a plugin ten minutes into my Claude Code session. It's listed, no errors, but nothing happens. Do I have to restart?**

Try a reload first. When a plugin is installed and error-free but you installed it during the current session, type this at the Claude Code prompt:

```text
/reload-plugins
```

The command prints `Reloaded:` followed by counts of plugins, skills, agents, hooks, and servers. If anything failed to load, the output adds `N errors during load. Run /plugin for details.`, where N is the number of errors. In that case, run `/plugin` and open the **Errors** tab, where each message comes with a guidance line.